After a strong run in stocks, an advisor notices that a client's equity weight has moved above target and wonders whether trading back is worth the tax bill. The client also has a withdrawal scheduled soon.

Step 4, Rebalance Prep, of the portfolio-rebalance-review skill in Anthropic's Claude for Financial Advisors plugin identifies the tax-aware adjustments that would bring a household back to target. It opens with a warning: "Don't rebalance for rebalancing's sake". Drift that stays within the allocation bands is fine, and tax costs can exceed the benefit of a trade. Where the case is close, the skill tells Claude to show the breakeven.

The scheduled withdrawal matters too. Claude is told to check pending cash flows, namely contributions, withdrawals and required minimum distributions (RMDs), before any sell appears in the plan.